A non-lawyer using Anthropic's claude-for-legal corporate-legal plugin can track status and get "what's blocking" reports freely, but a final "ready to close" certification needs an explicit yes to a question about attorney review. The user's role comes from the `## Who's using this` heading in `~/.claude/plugins/config/claude-for-legal/corporate-legal/CLAUDE.md`, which Claude is instructed to read before writing a closing memo or certifying that all conditions precedent (CPs) are satisfied. This check is the closing-checklist skill's consequential-action gate.